**Migrating to Claude Fable 5.1: prompts stay, effort gets retested**

Claude Fable 5.1 should handle existing Claude Fable 5 prompts well with no changes. The effort setting is a different matter. An effort level name doesn't correspond to the same amount of thinking across models, so a level chosen for Claude Fable 5 isn't automatically right for its successor. Re-run the effort sweep, meaning your evals at `low`, `medium`, `high`, `xhigh`, and `max`, even if you completed one earlier.